**Q: Honestly, nobody has run conflicts yet and I'm swamped. Can I tell `/matter-intake` I'll get to it later and have it set up the files anyway?**

That answer won't get you through. In the claude-for-legal litigation-legal plugin, `/matter-intake` treats a conflicts status of `not-run` as a gate. The skill will not create `matter.md`, `history.md` or a `_log.yaml` entry until the conflicts posture is resolved, and it states that "I'll do it later" is not an acceptable response. You must choose one of three paths: run conflicts now, mark them pending with an owner and a due date (allowed only if your practice profile declares parallel intake acceptable), or explicitly acknowledge a bypass with a documented rationale. Whichever you choose is captured in the record.